To turn 8,000 tasting notes into menu copy, a craft brewery's developer built a Go worker pool with a queue table and a progress file. None of the copy is urgent.

The Message Batches API on Claude Platform does this kind of asynchronous work at 50% of standard prices. In the Go SDK it takes three steps on `client.Messages.Batches`: `New` submits the requests, `Get` is polled until processing has ended, and `ResultsStreaming` reads the results.

```go
batch, err := client.Messages.Batches.New(ctx, anthropic.MessageBatchNewParams{Requests: requests})
if err != nil {
    log.Fatal(err)
}
for {
    batch, err = client.Messages.Batches.Get(ctx, batch.ID, anthropic.MessageBatchGetParams{})
    if err != nil {
        log.Fatal(err)
    }
    if batch.ProcessingStatus == anthropic.MessageBatchProcessingStatusEnded {
        break
    }
    time.Sleep(60 * time.Second)
}
stream := client.Messages.Batches.ResultsStreaming(ctx, batch.ID, anthropic.MessageBatchResultsParams{})
defer stream.Close()
for stream.Next() {
    fmt.Println(stream.Current().CustomID)
}
if err := stream.Err(); err != nil {
    log.Fatal(err)
}
```

Here `requests` is a `[]anthropic.MessageBatchNewParamsRequest`, one entry per tasting note.